**Our desktop agent ran fine for a while, then the API refused a screenshot the same size as the earlier ones. What changed?**

Check how many images that request carried. Over a long computer use run with the SDK computer toolset (beta, Python and TypeScript), a single request can end up holding more than 20 images. Once a request passes 20, the Claude API applies a stricter limit to each image in it, so a screenshot size that was accepted early on may no longer fit.

The SDK won't adjust for this, because it never reads or resizes images, and a rejected image ends the run. For long sessions, size the driver's screenshots and `zoom` images with the stricter per-image limit in mind, and manage the screenshot history that each request carries.